Which unanswered actions should a library's circulation assistant ignore after a model handover? Its developer, working with `claude-sonnet-5-6`, drafted a blunt rule: delete every tool call in the conversation that lacks a result, such as a leftover request to renew a loan.

The Claude API's rule is narrower and involves no deleting. Under Resumable Messages (beta), another model might take over a refused turn, and a `fallback` block marks the switch. The API skips a tool call when both of these hold:

- The call has no result.
- The call comes before a `fallback` block in the same `assistant` message.

A renewal request from the refusing model that meets both conditions is skipped, so the assistant doesn't renew the loan. If that call's block is complete, it still goes back in `messages` as received, with the `resumption-2026-10-08` beta header kept on the request.